Priya builds a small add-on for Claude Code that reacts to events during a session. Midway through testing it, Claude Code prints a line saying its background worker for hooks disappeared while her add-on was handling an event.

The add-on is a Claude Code mod, and the message has this form:

```
the hooks worker was lost with <mod>'s <event> hook in flight
```

A hook is the mod's code that runs for an event. The message names two things: the mod and the event whose hook was running when the worker was lost. The remedy is to fix that named mod, so Priya opens the mod and starts with the hook for the named event. One possible cause is that the mod itself crashed the hooks worker, but that is only one cause, so she doesn't assume it.